**Do automated preservations skip Access Transparency, so that only human-started ones get logged?**

*I assumed `cmek_preserve` tracked reviewer actions and nothing else.*

That assumption is wrong. A `cmek_preserve` event is the Access Transparency record of a CMEK content preservation, and on July 10, 2026, Anthropic clarified in the Access Transparency documentation that the event is written in both cases: when a human reviewer initiates the preservation and when an automated safety pipeline does.

The same July 10 update added material that helps if you parse these events. It documented two preservation reason codes, `policy_violation_investigation` and `csae_report`, and it included an example of filtering for the events along with a sample event payload.